# Recipe: ask for deeper reasoning on one late turn (Python SDK)

**Problem.** A long debugging chat on the Claude Messages API reaches its hardest question near the end. With adaptive thinking, where Claude picks its reasoning depth per request, thinking tends to shrink as a conversation lengthens, so this turn may get less than it needs.

**Solution.** Steer that turn from the prompt by appending an instruction to the user message. In this Python example, `history` is the list of earlier messages.

```python
client = anthropic.Anthropic()

question = "Given everything so far, what is the likely bug?"

response = client.messages.create(
    model="claude-opus-5-6",
    max_tokens=16000,
    thinking={"type": "adaptive"},
    messages=history + [{
        "role": "user",
        "content": question + " Please think hard before responding.",
    }],
)

for block in response.content:
    if block.type == "text":
        print(block.text)
```

The cached prompt is left as it was.

**The opposite instruction.** Ending a message with `Answer directly without deliberating.` asks for less thinking. Reserve it for easy turns, since cutting thinking on a task that needs it can make the answer worse. Claude Fable 5.2, Claude Sonnet 5.5 and Claude Haiku 5.5 do not reliably think less in response to a prompt; lower their effort level instead.

**Verify before release.** Replay the same conversations with the suffix and without it. Put the two runs side by side on answer quality, latency, output tokens and the frequency of thinking. Following the `thinking_tokens` usage field over a sample of real traffic reveals the effect of the change.